The Slack × Claude Managed Agents app, in its claude-quickstarts version, defines its agent and environment in YAML files matching `agents/slack-assistant/*.yaml`. In Claude Managed Agents, Anthropic's hosted agent runtime, an agent and a sandboxed environment are defined once and then run in sessions. The app creates both with the `ant` CLI and this script:

```
./agents/setup.sh
```

The `bun run setup` command from the old claude-cookbooks version is gone.